A ticket-resale platform calls Claude from an `AsyncAnthropic` client and needs both the reply and details of the HTTP exchange. While upgrading to 1.x of the `anthropic` Python SDK, a developer is unsure where `await` now belongs.

The `.with_raw_response` accessor on an async client returns `AsyncAPIResponse`, and the dividing line is the body. Reading it is asynchronous: `await r.parse()`, `await r.json()`, `await r.text()`, `await r.read()`, or `async for chunk in r.iter_bytes():`. Metadata stays as plain attributes that are never awaited: `.headers`, `.status_code`, `.url`, `.request_id`, `.retries_taken`, `.http_response` and `.elapsed`.

```python
r = await client.messages.with_raw_response.create(...)
print(r.status_code, r.request_id, r.retries_taken, r.elapsed)  # no await
message = await r.parse()                                       # body read
```

Only the call itself and the line that touches the body carry `await`.